A one-sentence batching rule can go in the system prompt of a Claude API application that uses parallel tool use, the feature that lets a single response contain several tool calls:

```text
Only batch tool calls that are independent of each other.
```

The sentence makes it less common for a model such as `claude-opus-5-6` to place calls with ordering needs in the same turn. It lowers the frequency of such batches without guaranteeing their absence, so the application still needs a way to handle dependent calls when they show up together.